**Staking, audit, login, historical and inventory exports in TRES**

Staking data leaves TRES Finance under STAKING_DATA, the code for Staking Rewards & Positions. An audit record uses AUDIT_LOG (Audit Trail / Log), sign-in records use LOGIN_HISTORY (Login History), and HISTORICAL_BALANCE yields the Historical Balance Format. In each case one code serves as both `exportFormat` and `entitiesType`. The pairing of `entitiesType` BALANCE with `exportFormat` COST_BASIS_INVENTORY identifies Cost Basis Inventory, which the tres-report-create skill for Claude Code marks as needing extra parameters and special handling.